The 1Password connector for Claude Duet handles the moment when a task arrives at a site that needs a login. At that point Claude Duet can request a login from the 1Password password manager and then keep going with the task. Its Claude marketplace listing calls this capability "Get past the sign-in page" and also warns that some sites aren't supported.